**Will this Claude Managed Agents config let my agent look things up with `web_search` and `web_fetch`? I figured the two `True` flags open enough.**

```python
"networking": {
    "type": "limited",
    "allow_package_managers": True,
    "allow_mcp_servers": True,
}
```

It won't. That Python SDK fragment uses `limited` networking and lists nothing in `allowed_hosts`, and in that state no `web_fetch` or `web_search` call returns a page or a search result. In a Claude Managed Agents (beta) cloud environment, `allow_package_managers` and `allow_mcp_servers` widen the sandbox's access, but they add no hosts for the two web tools. To get results, name the hosts that the agent should read, for example `"allowed_hosts": ["api.example.com"]`. Any host that you list there becomes reachable from the sandbox too.